**Q: On Claude Platform we run one organization for our customer-facing product and another for staff. I'm an admin in the staff one, so can I poke around the Verification Portal from there to get started on EFS?**

Hold off. Opening the Verification Portal, Anthropic's site for program applications, from your internal organization before the link is made can block you from linking it later.

For Enterprise Frontier Safeguards (EFS, in beta) on Claude Platform, the order for your setup is:

1. Apply from the organization that serves your customers.
2. Wait for approval.
3. Link the internal organization.

More generally, a company on Claude Platform can link its other Claude organizations once it has been approved.